**The `effort` parameter on Claude Opus 5**

The `effort` parameter controls how much Claude Opus 5 thinks, meaning how much step-by-step reasoning it does before answering. Its placement is a gotcha: `effort` belongs inside `output_config`, not next to the `thinking` block. In a Python SDK call to `client.messages.create`, the two arguments are separate, and only the second one holds the effort level:

```python
thinking={"type": "adaptive", "display": "summarized"},
output_config={"effort": "high"},
```